Rewriting a parcel-locker support service from Java to Go, a developer reaches the code that retries declined Claude requests on another model. The Java version creates a state object with a `create()` call, and he wants the Go equivalent.

Both SDKs include the client-side refusal fallback middleware (beta), which retries responses with `stop_reason: "refusal"`. In Java it is `BetaRefusalFallbackInterceptor`, and the state goes in through the request options builder:

```java
BetaFallbackState state = BetaFallbackState.create();
RequestOptions.builder().fallbackState(state)
```

In Go the middleware is `betafallback.BetaRefusalFallbackMiddleware()`. The state is a pointer to an empty struct literal, and a helper function passes it:

```go
state := &betafallback.BetaFallbackState{}
betafallback.WithBetaFallbackState(state)
```

So the port swaps `BetaFallbackState.create()` for `&betafallback.BetaFallbackState{}`, and swaps the builder's `fallbackState(state)` call for `betafallback.WithBetaFallbackState(state)`.